**`--continue`, `--allowedTools`, and `--output-format` with `claude -p`**

Three options often accompany `-p`, the flag that runs Claude Code non-interactively. `--continue` continues a conversation. `--allowedTools` auto-approves the tools that you name. `--output-format` requests structured output. The command below shows `--allowedTools` approving three tools for a non-interactive run. These are common companions of `-p`, although not every Claude Code CLI option can be used with it.

```bash
claude -p "Find and fix the bug in auth.py" --allowedTools "Read,Edit,Bash"
```